For a data-cleaning service aimed at small museums, a solo developer needs Claude to work through messy collection spreadsheets by itself. He has started writing his own loop, a container to isolate the work, and a way to show progress live, and that plumbing is now larger than the product.

Claude Managed Agents covers that layer. It launched in beta on April 8, 2026, as a fully managed agent harness, meaning the infrastructure that runs Claude as an autonomous agent. At launch it came with secure sandboxing, built-in tools, and streaming through server-sent events, which match the three pieces he was building by hand.

The work happened through the API: a developer created agents, configured containers, and ran sessions. Every Claude Managed Agents endpoint required the beta header `managed-agents-2026-04-01`, so he had to send it on each of those calls.